Chapter 04 of Anthropic's guide "Building effective AI agents" is titled "Looking forward: the future of building AI agents" and closes the guide. In it, Anthropic states what successful implementation of AI agents requires: aligning technical complexity with business value. The chapter sets this against a different habit, which it describes as "chasing the most sophisticated architecture you can build."